**What did Vega say it was building next, and did its CTO have advice for teams building on Claude?**

In its Claude case study, Vega named agentic search as the next thing it was shipping. The feature lets AI agents execute complete multi-step threat hunts across an organization's entire security environment. Eli Rozen, Co-founder and CTO of the cyber defense company, offered three pieces of advice. The first: "Choose the right model for each task instead of defaulting to the largest model." The other two: "Rigorously measure quality in production, and build durable platform capabilities that outlast any single foundation model."